Watching an app come together while Claude builds it is done through preview links that Claude shares as it works. The user describes the screens and logic they want, and Claude builds them either in a newly created app in the user's Bubble account or in an existing one it connects to. Bubble's listing in the Claude marketplace attributes this workflow to the Bubble MCP, which is in beta.